**Why the advice in a response may be unreadable**

A developer prints a Claude API response and cannot make out what the advisor model told the executor model. If the advisor was `claude-opus-5-6`, that is expected, since it returns encrypted advice that the executor reads and the application cannot. Setting `claude-opus-4-8` as the advisor solves this:

```json
{
  "type": "advisor_20260301",
  "name": "advisor",
  "model": "claude-opus-4-8"
}
```

The beta advisor tool delivers advice within the response's `content` (`Content` in C# and Go), in a block named `advisor_tool_result`.